**Screen reader mode and rendering in Claude Code**

Screen reader mode makes Claude Code render as plain scrolling text at all times, with one exception: attached background sessions. The usual guidance about switching to fullscreen rendering therefore doesn't apply in this mode. If you run `/tui fullscreen` in screen reader mode in any session other than an attached background session, Claude Code prints an explanation and does not switch.